**A self-enabled plugin's hooks no longer fire**

Jonas, a backend developer at a travel company, enabled a plugin for himself in Claude Code, and its hooks have stopped running. His administrator wanted control over which hooks execute across the organization and set `allowManagedHooksOnly`.

This key restricts which hooks run. It belongs in managed settings, the policy file or server-delivered policy that every machine in the organization reads. It doesn't trust hooks from plugins that users enable themselves, and Jonas turned this plugin on with his own hands, so its hooks fall outside what the policy trusts. Because the restriction comes from managed settings, his next step is to raise the plugin with the administrator.